**Criteria that can be verified against a response**

"The response does not fabricate API parameters" can be checked by looking at the response, and so can "the response cites at least one source from the context". An instruction like "rate helpfulness 1-5" names nothing specific to check. For evals of Claude apps, statements of the first kind are the right material for the judge's rubric, both when the judge scores one output on its own (pointwise) and when it compares two candidates (pairwise).